**Q: If I skip a few questions in the corporate-legal interview, I take it I get a chance to review what's missing before the profile is saved?**

That's right. Before writing the practice profile, the cold-start-interview skill in Anthropic's corporate-legal plugin tells Claude to review the interview and list any questions that were skipped or answered with placeholders, especially the seed documents (your own memos, minutes, consents and org chart) for each active module. Claude then asks, "Want to fill any of these now, or leave them as placeholders?" and waits for your reply. The skill forbids writing a profile with silent gaps. Every placeholder should be a deliberate choice you made to skip, not a question that scrolled past.